The async tool flow on the Claude Messages API, available on select models such as Claude Opus 5.5, runs in this order:

1. Claude calls the slow tool with a `tool_use` block.
2. The application starts the work and replies with a `tool_result` block whose `status` is `"running"`.
3. The conversation goes on while the work runs.
4. When the tool returns its output, the application sends the outcome in another `tool_result` block for that same call.
5. Claude answers.